Endpoint URL and authentication are the two settings to review when a Claude in Microsoft Foundry deployment migrates between Hosted on Azure and Hosted on Anthropic. Both stay as they are if the replacement deployment sits in the same Foundry resource as the old one. A replacement in a new resource requires updating both to point at that resource. With the Python SDK, the resource is named when the client is built:

```python
from anthropic import AnthropicFoundry
from azure.identity import DefaultAzureCredential, get_bearer_token_provider

token_provider = get_bearer_token_provider(
    DefaultAzureCredential(), "https://ai.azure.com/.default"
)

client = AnthropicFoundry(
    resource="new-resource",  # the resource that holds the new deployment
    azure_ad_token_provider=token_provider,
)
```